Checking the SDK version and working with exported logs in the Zoom Video SDK for Windows are done directly on the `IZoomVideoSDK` interface. The version arrives as a `const zchar_t*` from `getSDKVersion()`. A log export, requested with `exportLog()`, returns that type as well. Clearing exported logs differs in its result, a `ZoomVideoSDKErrors` value, and the method for it is `cleanAllExportedLogs()`. The Zoom plugin in anthropics/knowledge-work-plugins records these methods in its Windows API reference. Below, `sdk` is an `IZoomVideoSDK*`.

```cpp
const zchar_t* version = sdk->getSDKVersion();
const zchar_t* exported = sdk->exportLog();
ZoomVideoSDKErrors result = sdk->cleanAllExportedLogs();
```